`ZoomCCItem` is the object that an Android app builds during channel initialization in the Zoom Contact Center SDK and then passes to `service.init(item)`. The lifecycle guide in the partner-built Zoom plugin, part of Anthropic's knowledge-work-plugins repository, lists what it is built with. Two fields stand on their own, one slot takes either of two identifiers, and campaign fields are added only when needed:

```
sdkType
entryId or apiKey
serverType
campaign fields (when needed)
```